# Worked example: adding an organization and checking the Claude for Government Web import

An agency has moved from Claude for Government Web, the retired web app, to Claude Desktop connected to Claude for Government. Its administrator, Priya, adds a new organization for a field office whose staff want their earlier conversations and projects. Those come across through the Claude for Government Web import, which each user runs for their own data once their Claude Desktop is up to date.

**Test with one person.** An organization that an administrator adds doesn't always have the import enabled. Priya therefore moves only Marcus into the new organization and asks him to start an import.

**Read the result.** Marcus's Claude Desktop is up to date, but it doesn't offer the import. Priya leaves the rest of the office where they are and asks the agency's Anthropic representative to enable the import for the new organization.

**Expect a restart.** When Anthropic enables it, Claude Desktop asks anyone already in that organization to restart within the agency's restart deadline. Marcus is the only member so far, so he is the only one asked. Had Priya moved the whole office in first, all of them would have received the request.

**Move the others and remind them.** With the import enabled, Priya moves in the remaining staff. Because each of them has to run the import personally, she turns on the **Show the Claude for Government Web import banner** switch on the **Config** page as a reminder.